Rigor, objectivity and open acknowledgment of uncertainty are what the claude-agent-sdk-demos research agent asks of Claude when it verifies a claim. Where uncertainty exists, Claude is told to acknowledge it. That direction forms the closing line of the `/fact-check` command's prompt, which Anthropic's repository keeps in `research-agent/.claude/commands/fact-check.md`, directly below the report template.